`ant beta:worker poll` accepts sessions that have memory stores attached, but this `ant` CLI worker for self-hosted Claude Managed Agents never mounts those stores. The session runs, the agent sees nothing at `/mnt/memory/<store-name>/`, and no memory changes sync back to Anthropic. The CLI poller can stay in the design with a split arrangement: `ant beta:worker poll --on-work` remains on the host, while the per-session sandbox runs the SDK worker's `EnvironmentWorker.handle_item()`, the method that services one already-claimed work item.